IT staff and admins on Team and Enterprise accounts are the listed audience for a Slack feature that lets Claude be configured for a public channel ahead of its arrival there. Those two account types, the "IT and admins" department and the Slack surface all appear on the Claude changelog entry of Oct 20, 2026. The feature is in beta and works through Claude Tag's admin settings.